**Q: I assumed every Claude Managed Agents cookbook notebook just imports one shared helper for streaming events. Correct?**

Not every one. The Claude Managed Agents cookbooks in anthropics/claude-cookbooks walk through the streaming event loop line by line in `CMA_iterate_fix_failing_tests.ipynb`, then factor it into `utilities.stream_until_end_turn`. Other notebooks import that helper instead of repeating the `match ev.type:` block.

Two notebooks are exceptions: `CMA_gate_human_in_the_loop.ipynb` and `CMA_with_mongodb_atlas.ipynb` keep the loop inline. Their agents use custom tools, and custom-tool agents have to handle `requires_action` idle bounces in addition to `end_turn`. The `stream_until_end_turn` helper doesn't cover the `requires_action` case, so those two notebooks write the loop out themselves.